Lena, a QA tester, reads an answer from her team's multi-document assistant and cannot tell which document it came from. She has been guessing from the wording of the reply.

If the assistant follows the Claude Cookbook notebook "Multi-document agents" (March 2, 2024), the verbose trace states the choice. That Python notebook uses LlamaIndex with Claude Opus 5.5 (`claude-opus-5-5`), builds one `ReActAgent` (a tool-calling agent) per city, and creates the top-level engine over them with `verbose=True`:

```python
query_engine = vector_index.as_query_engine(similarity_top_k=1, verbose=True)
response = query_engine.query("Summarize about the sports teams in Boston")
```

The first lines of the output name the selected agent and repeat the query:

```text
Retrieval entering Boston: ReActAgent
Retrieving from object ReActAgent with query Summarize about the sports teams in Boston
```

To check the routing, Lena compares the name after "Retrieval entering" with the document she expected. Here a Boston question reached the Boston agent.